**Q: Does a `--transform` path that finds nothing abort an `ant` stream halfway through?**

It doesn't. In the Claude API's `ant` CLI, `--transform` takes a GJSON path and runs it against each item of a list or a stream. An item that the path doesn't match prints in full, and the command does not fail. Expect unfiltered items mixed into the output, with no error to flag them.

One list case is stricter. Adding `--format raw` makes the path run against the response body, so a miss fails just as it does for a command that returns a single resource: exit code 1, nothing on stdout, and the error plus the body on stderr.

```bash
ant models list --transform nosuchfield --format jsonl   # items print in full
ant models list --transform nosuchfield --format raw     # exit code 1
```